**Q: My Claude Managed Agents agent only ever needs two sites that I know up front. I put them in `allowed_domains` on the fetch tool. The environment uses `limited` networking. Anything else to do?**

One more step. Listing known sites in `allowed_domains` is the right move whenever you enable `web_fetch` or `web_search` from `agent_toolset_20260401` and can name the sites in advance.

Under `limited` networking, the same sites should also be added to the environment's `allowed_hosts`. `limited` is the one `networking` choice that restricts the two web tools, so in that case there are two lists to fill: `allowed_domains` in the tool's settings and `allowed_hosts` on the environment. Put both of your sites in each.